**Why the biggest score is the wrong pick**

Oluwaseun is testing a search tool for a hotel chain's staff guide. Every result arrives with a number, and he has been choosing the passage with the largest one, as he would with a review rating. The passages he picks keep being the weaker matches.

The numbers run in the opposite direction. In a RAG (Retrieval-Augmented Generation) vector search that uses cosine distance, as the custom `VectorIndex` class in the Claude Academy course "Claude with Amazon Bedrock" does, a lower distance means higher similarity. The score compares the embedding (numerical vector) of the user's query with the embedding of a stored chunk, and closer distances mean better matches.

Oluwaseun should treat the smallest distance as the best result. The distance also helps him understand how confident the system is about the relevance of each result.